After migrating a brewery inventory assistant to a new Amazon S3 bucket, a developer drafts a pull request that strips the old one down: versioning off, lifecycle rules gone, IAM roles removed.

None of it should merge yet. The old bucket was customer-owned storage for Enterprise Frontier Safeguards (EFS, in beta on Claude Platform) and now shows **Draining**, meaning a workspace used it before but none does now. In that state, five things stay in place: the bucket, its versioning, its lifecycle rules, its KMS key, and its IAM roles.

The bucket and Anthropic's access to it are needed until two conditions both hold: everything inside is past the retention period, and the bucket no longer appears under **Storage destinations** on the Claude Console's Data retention page. Some objects remain in the bucket even then.